**Test connection passed. Is my upload policy good to ship?**

*Our admin clicked the button, saw the allow verdict, and marked the whole Inference hooks rollout as verified, including the new file-handling branch I wrote last week.*

The file-handling branch hasn't run yet. In Inference hooks, a Claude Enterprise feature, **Test connection** never sends a file frame, which is the request with `type` `"file"` that asks your AI security server to allow or deny an upload. A passing test reports the verdict your server returned for the test request and says nothing about uploads.

Anthropic sends a file frame when a member uploads a file that a file check covers. File checks are in beta, and only organizations with **Check files** on receive those frames.